`forkSession()` branches a conversation from a given point. The Claude Agent SDK for TypeScript added it in version 0.2.76. Its first argument is the ID of the session to branch, and its second argument, for options, can be left out. It joined session functions from the two preceding releases, `renameSession()` in 0.2.74 and `getSessionInfo()` and `tagSession()` in 0.2.75, which also take the session ID first.

```ts
forkSession(sessionId, opts?)
```